# Recipe: one round trip with Claude's browser use tool

A round trip in browser use has four stages: request, tool calls, execution, and results. This recipe follows them with the Anthropic Python SDK and the Messages API.

**1. Declare the toolset.** Add one entry to `tools`. It has a `type` of `browser_toolset_20260801` and no `name`.

```python
client = anthropic.Anthropic()

response = client.messages.create(
    model="claude-opus-5-6",
    max_tokens=2048,
    tools=[{"type": "browser_toolset_20260801"}],
    messages=[
        {
            "role": "user",
            "content": "Open example.com/docs and find the pricing link.",
        }
    ],
)
```

**2. Inspect the reply.** When Claude wants the browser, the response ends with `stop_reason: "tool_use"` and holds one or more `tool_use` blocks. Each block calls a member tool, which is one of the individual actions in the toolset. The block's `name` identifies the member, and `toolset_name` identifies the toolset:

```json
{
  "type": "tool_use",
  "id": "toolu_01NRLabsLyVHZPKxbKvkfSMn",
  "name": "navigate",
  "toolset_name": "browser",
  "input": { "url": "https://example.com/docs" }
}
```

**3. Execute.** Pass the calls to your executor, the part of your application that drives the browser and produces tool results. Run them in the order in which they appear.

**4. Return the results.** Build one `tool_result` for every `tool_use` block. A turn with two calls needs two results, and both can go in a single `user` message in the next request. Each result sets `tool_use_id` to the `id` of the call that it answers and echoes `"toolset_name": "browser"`.

Repeat stages 2 to 4 until Claude answers in text.